Every question sent to a tabletop game's rules helper carries the whole rulebook as a cached prompt. Going over costs, Stefan notices that the occasional second attempts, made after the first model declined, involve writing the rulebook to cache all over again.

This is expected when application code retries a refusal, meaning a Claude API response with `stop_reason: "refusal"`, on another model. The retry begins with a cold cache, and it writes the prompt to the second model's cache. A retry from `claude-haiku-5-5` to `claude-sonnet-5-5`, for example, writes the rulebook into the cache for `claude-sonnet-5-5`.

Claude Platform offers fallback credit for this cost. On models that return a token, redeeming the credit avoids it. The condition matters, so Stefan first confirms whether his model is one that returns a token before he counts on the saving in his estimates.